Priya is refactoring a huge legacy source file and wants Claude Code to take it in as one piece, since functions at the bottom depend on definitions at the top. So far she has been typing "keep reading" after each chunk.

The direct approach is to ask for the entire file, for example, "Read all of this file in one go before suggesting changes." Claude Code's Read tool normally returns content only up to default limits, but when Priya asks for the whole text file, Claude can set `allow_large: true` on the Read call to go past them.

Two conditions apply. The context window must have room for the file, and she needs Claude Code v2.1.296 or later.